A served-version change in the Plugins API picks which version of a plugin the members of a Claude Enterprise organization receive. It covers both promoting a version and rolling back to one, and it is sent as `POST /v1/organizations/plugins/{plugin_id}`. Organizations that use a customer-managed encryption key lose this operation while the key is unavailable: the request returns `400` with `cmek_key_disabled` or `cmek_key_network_blocked`, and it can also return `503`. Promotion and rollback become possible again after the key is restored.